**Majority vote across three agents for support replies?**

*Wrong answers hurt us, so I plan to have three agents answer each ticket and pick the winner, or else have my server open a second session to audit the reply. We're on Claude Managed Agents.*

Avoid both designs. In Claude Managed Agents (beta), an agent that handles questions or problems one at a time, such as a support agent, a tutoring solver or Q&A over documents, should work out each answer itself. That means no roster of extra solvers, checkers, voters or auditors, and no client-side second pass (a re-check loop, another session or another model call) that checks the answer, votes on it or asks for another.

A strong accuracy goal doesn't change this, because each extra pass multiplies the cost of every answer. If a checker is an explicit requirement, build it and state that added cost.